**The new projects experience versus classic projects**

The new projects experience in claude.ai defines a project as one ongoing conversation. Within it, Claude coordinates related work and starts a thread for each task. A classic project is organized differently: it bundles chats. For Claude Enterprise organizations, the Compliance API's project endpoints return both kinds together in one list and describe them with the same fields.